`autoMode.environment`, the setting that tells Claude Code's auto mode classifier what your organization trusts, can be filled in by stages. Start with the defaults, which the literal string `"$defaults"` keeps in the array, and add your source control org and key internal services. Trusted domains and cloud buckets come next. The remaining entries can be added as blocks come up.